**Q: Our lab's instrument isn't on the supported list for the instrument-data-to-allotrope skill. I assume that means we're out of luck and it can't convert our exports?**

That assumption is mistaken. The list covers only instruments with native parsers in the allotropy library. The supported-instruments reference for this skill, which ships in the Bio-Research plugin of Anthropic's knowledge-work-plugins repository, says that data from an unlisted instrument can still be converted. There is a condition: your data must contain recognizable measurement fields, such as sample IDs, values, units and timestamps, and those fields must map to an ASM technique schema, meaning one of the Allotrope schemas that the skill converts data into. For tabular exports (CSV, Excel, TXT), the skill has a flexible fallback parser that maps columns to ASM fields.